**Q: Our Vertex AI project has been calling Claude since well before summer 2026. Does that exempt Claude Sonnet 5.5 from the thinking-mismatch error?**

It doesn't guarantee an exemption. On Google Cloud Vertex AI and Amazon Bedrock, the cutoff is August 31, 2026. When `prefix_mismatch_behavior` is unset on Claude Fable 5.1, Claude Opus 5.5, Claude Sonnet 5.5 or Claude Haiku 5.5, accounts and projects that first used Claude on that platform on or after that date get the 400 when a replayed `thinking` block fails the preserved-thinking check (the test that the block still matches the system prompt, tools and earlier messages). A project like yours, which started earlier, might or might not get the 400. Keep history append-only, set the field, or write code that copes with either result.